**I assumed the Lusha plugin for Claude was only good for pulling cold lists. Is that its sole use?**

No, list building is one of four uses that Lusha's listing in the Claude marketplace recommends. Besides building prospect lists, the listing suggests the plugin for researching accounts before a call and for qualifying inbound leads. The fourth recommended use is natural language prospecting inside Claude, meaning that you ask for what you want in ordinary words. One sample request from the listing is "find me [title] at [company type]". The plugin works from Lusha's B2B database and sales intelligence platform.